**I forgot to set a budget when I started my Managed Agents session. I'll just add it with an update, right?**

That won't work. The Claude API's beta Update Session endpoint (`POST /v1/sessions/{session_id}`) refuses to put a budget, meaning an enforced spend ceiling, on a session that was created without one. The request is rejected with reason `budget_create_only`. Update Session can only replace the budget of a session that had one from creation.

Removal is likewise one-way. Once you send `budget: null`, the ceiling is gone and cannot be re-added to that session. If all you want is a different limit, send a replacement budget object instead of removing the old one first.